Three messages make up the second request of a tool exchange with thinking in the Anthropic Python SDK: the original user question, the assistant's untouched content including any `thinking` blocks, and a user message holding the tool output. All other arguments match the first call to Claude Opus 5.6. Each piece of output is a `tool_result` block whose `tool_use_id` is the `id` of a `tool_use` block, and `client.messages.create` sends it.

```python
import anthropic

client = anthropic.Anthropic()
tool = {
    "name": "get_stock_price",
    "description": "Get the current stock price for a ticker symbol.",
    "input_schema": {
        "type": "object",
        "properties": {"ticker": {"type": "string"}},
        "required": ["ticker"],
    },
}
question = {"role": "user", "content": "What is AAPL trading at?"}

response = client.messages.create(
    model="claude-opus-5-6",
    max_tokens=16000,
    thinking={"type": "adaptive", "display": "summarized"},
    tools=[tool],
    messages=[question],
)

tool_results = [
    {"type": "tool_result", "tool_use_id": block.id, "content": "200 USD"}
    for block in response.content
    if block.type == "tool_use"
]

continuation = client.messages.create(
    model="claude-opus-5-6",
    max_tokens=16000,
    thinking={"type": "adaptive", "display": "summarized"},
    tools=[tool],
    messages=[
        question,
        {"role": "assistant", "content": response.content},
        {"role": "user", "content": tool_results},
    ],
)
```